Two engineers at a print shop each wrote desktop-control code for the layout software, one last year and one this month. To merge the work quickly, they propose listing both tool definitions in a single `tools` array and letting Claude pick.

That plan does not work. Computer use on the Claude API, which lets Claude act on a desktop through screenshots, mouse and keyboard, has two request shapes, and the two forms can't share a request. The current shape is the computer toolset, `computer_toolset_20260801`, which is generally available with no beta header. The earlier shape is the `computer_20251124` tool, which needs the beta `computer-use-2025-11-24` and keeps working only on the models and platforms that offer it.

Each request carries one form. Since the shop runs Claude Sonnet 5.6, where the earlier tools return a 400, they keep the toolset:

```json
{"type": "computer_toolset_20260801"}
```